**Q: With all those connectors and playbooks, I assume Anthropic's on-call Claude Tag agent nails the diagnosis on the first try and the humans just watch?**

No. Sachin Malhotra of Anthropic's Continuous Integration team said in his August 18, 2026 article that, even with its tools and context, Claude doesn't always get it right the first time. In his words, "Human intuition and experience matter." Claude Tag, which puts Claude in the team's on-call Slack channel, lets the team troubleshoot incidents in what he called multi-player mode. Either the human or Claude can steer the investigation or add a hypothesis in real time, so they work the incident together.